One config file sets the model for both agents at an electric-bike maker: a coder that patches the dealer portal and a researcher that writes supplier reports. Both use Claude Fable 5.1, and Sunita plans to bump them to Claude Fable 5.2 after testing only the coder.

In Anthropic's measurements, this upgrade moved in opposite directions on two benchmarks. On 463 problems of its SWE-bench Pro subset at default effort, Fable 5.2 solved 96.3% against 92.4%, and the cost per solved task rose from $1.17 to $1.39 USD. On 44 DeepResearch Bench II tasks, Fable 5.2 cost 20% to 61% less at each effort level and scored 4.7 to 7.0 points lower.

Sunita should check Fable 5.2's data retention requirements, then test each agent separately on its own tasks, comparing score and cost per completed task before switching either one.